**Adding your own command to Claude Code, and how the included ones work**

To create a custom command in Claude Code, you write a skill, which is a prompt handed to Claude. Some commands that ship with Claude Code use the same mechanism and are called bundled skills. Others spread work over many subagents while running in the background; these are bundled dynamic workflows. Most included commands are neither, since their behavior is programmed directly into the CLI, and they are known as built-in commands.